The Ad hoc level, lowest in the four-level example maturity model of Anthropic's code modernization playbook, is marked by what is missing. There is no documentation, there are no test suites and there are no transition plans. Knowledge of the legacy systems lives solely in the heads of retiring experts. The playbook adds that technical debt compounds at this level, because teams add workarounds to avoid touching core legacy code.